**I use a third-party cloud sandbox that comes with Claude Code installed. I heard subscription logins are banned on outside platforms. Can I sign in with my own Claude plan there?**

You can. Anthropic's restriction targets third-party developers who offer Claude.ai login in their own applications or who collect, store, or intermediate Claude.ai credentials. It doesn't stop an end user from signing in to the unmodified Claude Code binary with their own Claude subscription. That includes a platform that hosts Claude Code under Anthropic's conditions: the platform has agreed to the Commercial Terms of Service, runs the binary as published, and doesn't pay for, resell, or intermediate your usage. The sign-in itself must complete through Anthropic's own flow.